For work with Jira issues and Atlassian accounts, the Claude marketplace has a plugin that lists five tools named for those products. Three of the names concern issues: `getJiraIssue`, `editJiraIssue` and `addCommentToJiraIssue`. The remaining two concern users and accounts: `atlassianUserInfo` and `lookupJiraAccountId`. They appear under the "Tools" heading on the page for Natoma, a plugin that connects Claude to internal tools, enterprise apps and data.